**Leftover credentials that can override a `user_oauth` profile**

Setting up a `user_oauth` profile, the configuration profile that carries a Linked billing customer's access token, ends with a cleanup step. Any other credential left in the agent's sandbox can win over the profile, so each one must be removed. For this Claude Platform OAuth (Beta Service) setup, the cleanup covers at least two general environment variables, `ANTHROPIC_AUTH_TOKEN` and `ANTHROPIC_API_KEY`. Where Claude Code is the client, it also covers the `apiKeyHelper` setting and the `CLAUDE_CODE_OAUTH_TOKEN` environment variable.